**Q: We reach Prometheus through Grafana. Is there some way to hit Prometheus's own API, say for metadata or label values, by going through Grafana?**

There is. Grafana's `GET/POST /api/datasources/uid/{uid}/resources/{path}` proxies calls to the datasource's own API, where `{uid}` identifies the datasource and `{path}` is the path on that API. The grafana-api skill in Anthropic's claude-tag-plugins repository lists three Prometheus examples, written out in full here:

```
/api/datasources/uid/{uid}/resources/api/v1/metadata
/api/datasources/uid/{uid}/resources/api/v1/label/__name__/values
/api/datasources/uid/{uid}/resources/api/v1/series
```

They reach Prometheus's metadata endpoint, the values of its `__name__` label, and its series endpoint. The proxy route accepts both `GET` and `POST`.